**I'm new to research, and my team wants to really get why customers do what they do. Which method does the user-research skill in Anthropic's Design plugin point to, and how many people would I have to talk to?**

User interviews are the match. The user-research skill, found in the Design plugin of Anthropic's knowledge-work-plugins repository, lists interviews as best for "Deep understanding of needs and motivations". It gives a sample size of 5-8 participants and a time of 2-4 weeks. For comparison, the same skill puts surveys at 100+ and describes them as best for quantifying attitudes and preferences. Since your question is about customers' needs and motivations, the skill's guidance comes to five to eight interviews in a study of two to four weeks.